Two admins compare notes. One runs a Team plan for a marketing studio, the other an Enterprise plan for a manufacturer. At the manufacturer, Claude dropped off a call the moment a supplier dialed in, while at the studio it sits in on client calls.

Both outcomes match the defaults in Claude Meetings, Anthropic's beta feature that lets Claude join video calls. On Team plans, Claude can join calls with outside guests by default, and an admin can turn this off. On Enterprise plans, Claude stays out of those calls, and leaves if someone from outside joins partway through, until an admin allows it. The manufacturer's admin has to allow such calls for Claude to stay; the studio's admin acts only to stop them.